`cma-server-keys` is the Kubernetes Secret to edit when self-hosted Claude Managed Agents logs `sealed under a different encryption key` during a rollback or a restore. Put the keys from your encryption key rotation into it, using the variables `CMA_STORE__CREDENTIALS_ENCRYPTION_KEY` and `CMA_STORE__CREDENTIALS_ENCRYPTION_KEYS_RETIRING`, and then start the old server again. Docker Compose installations set the same two variables in the `.env` file of the old release.